# Hook resolution in Claude Code

Hook resolution is the sequence Claude Code follows to decide whether a hook runs and what comes of it. A hook is a user-defined handler, such as a shell command, tied to a point in the session lifecycle. For a tool event like `PreToolUse`, there are five stages:

1. The event fires.
2. The matcher is compared with the tool name.
3. The handler's optional `if` condition is checked.
4. The handler runs.
5. Claude Code acts on the result.

A mismatch at stage 2 or stage 3 skips the hook, and the tool call proceeds.